Identity-provider JWTs, the signed tokens that Workload Identity Federation exchanges for Claude API access tokens, are already available to the workload on most platforms. Where to find one depends on where the code runs:

- Kubernetes: a projected service-account token.
- Google Cloud: the metadata server.
- Azure: the Instance Metadata Service (IMDS).
- GitHub Actions: the OIDC endpoint.

The Anthropic SDK posts that JWT to Anthropic and receives a short-lived access token in return.